**I just want to rename a Claude Managed Agents session on Amazon Bedrock from my terminal. What does the curl command look like, auth and all?**

Call the beta Update Session endpoint and sign the request with AWS SigV4 (AWS's request-signing scheme) using curl's `--aws-sigv4` option. Set `AWS_REGION`, `SESSION_ID`, `AWS_ACCESS_KEY_ID`, `AWS_SECRET_ACCESS_KEY` and `AWS_SESSION_TOKEN` first, then run:

```bash
curl https://bedrock.$AWS_REGION.amazonaws.com/anthropic/v1/sessions/$SESSION_ID \
    -H 'Content-Type: application/json' \
    -H 'anthropic-version: 2026-10-21' \
    -H 'anthropic-beta: managed-agents-2026-04-01' \
    --aws-sigv4 "aws:amz:$AWS_REGION:bedrock" \
    --user "$AWS_ACCESS_KEY_ID:$AWS_SECRET_ACCESS_KEY" \
    -H "x-amz-security-token: $AWS_SESSION_TOKEN" \
    -d '{
          "title": "Claim 2291"
        }'
```

Replace `Claim 2291` with your own title of 1 to 500 characters. A 200 response returns the session object, with the new value in its `title` field.